Zoom Video SDK BYOS (Bring Your Own Storage) supports two ways for Zoom to authenticate to the customer's S3 bucket. AWS Access Key is the one that the Zoom plugin for Claude labels simpler: the customer enters an Access Key ID and an Access Secret Key, Zoom encrypts both values, and the customer clicks Save. Cross Account Access is labeled more secure and relies on an IAM role, which Zoom assumes to reach the bucket.